**Catching geometry left by an earlier call**

Because the Fusion add-in can replay a previous script, a write may add bodies or sketches nobody intended. The Claude for Manufacturing plugin's CAD adapter reference catches this with two read-only listings, one before and one after each design or CAM step; a fresh document should list nothing at first. New items not matching by name what the step created fail it. If they appear in a fresh document, retrying waits until the user has restarted Fusion. The outcome, whether failed with both lists, clean, or "Not checked", goes into the geometry estimate's `document_integrity`.